# Keeping Claude from invoking one particular skill

Claude is free by default to invoke skills in Claude Code, so hiding one from it takes an explicit step. Setting `user-invocable: false` is the wrong step, because it blocks only the user and leaves the skill available to Claude. To take the skill out of Claude's context completely and prevent calls to it through the Skill tool, add this line to the skill's frontmatter: `disable-model-invocation: true`.